# Choosing an Anthropic Ruby SDK version for a cloud platform

The minimum version of the Anthropic Ruby SDK that a team needs depends on the cloud client it uses and on the features it calls through that client.

| Need | First version | Release date |
|---|---|---|
| Google Cloud v1 endpoints and the organization endpoint | 1.81.0 | 2026-10-20 |
| User profiles on the Google Cloud client | 2.3.0 | 2026-10-23 |
| A Microsoft Foundry client | 2.5.0 | 2026-11-04 |
| `middleware:` on the AWS and Bedrock Mantle clients | 2.7.0 | 2026-11-09 |

**On Microsoft Foundry,** start at 2.5.0, where the client was introduced. The same release added error classes for HTTP statuses and API error codes, gave `APIStatusError` the methods `#api_message`, `#error_code` and `#details`, and added error details types and new error type values.

**On AWS or Bedrock Mantle,** choose 2.7.0 or later if the application passes `middleware:` to the client, since that release is where those two clients began to accept it.

**On Google Cloud,** the date to watch is not the one on which User Profiles became generally available. General availability came with 1.81.0, yet `user_profiles` calls on the Google Cloud client went on raising `NotImplementedError` until 2.3.0 added them and routed them to the organization endpoint.

Teams that track the state of user profiles should also note three other releases. Version 1.82.0 (2026-10-20) added organization webhook endpoints and user profile enforcement events. Version 2.1.0 (2026-10-21) added enforcement status, enforcement actions and a filter to user profiles. The `user_profile.program_status_updated` webhook event followed in 2.7.0.